**Q: The Claude Code Migration Kit README mentions case studies with numbers. I assume the feasibility report isn't supposed to borrow those figures for my own repo?**

Correct. In Anthropic's Claude Code Migration Kit, `prompts/00-feasibility.md` says the README's case-study numbers are not estimates for the repository being surveyed.

The prompt gives the README a narrow role. Claude is told to open the report by restating the README's six steps, one line each. Past that opening index, "the README is your rubric, not your evidence": it may be cited only to name the step being applied, never to support a claim about your repository. The same passage tells Claude not to run the kit's other prompts yet.